# Code review: a sandboxed build script with a broken handler (Python Agent SDK)

The submitted script runs a build through the Python Agent SDK's `query()` with command sandboxing on:

```python
options = ClaudeAgentOptions(sandbox={"enabled": True, "failIfUnavailable": True})

try:
    async for message in query(prompt="Build my project", options=options):
        print(message)
except ProcessError as e:
    print(f"exit code {e.exit_code}")
except ResultError as e:
    if e.subtype != "success":
        print(f"failed: {e}")
```

**Clause order.** The `ResultError` branch is unreachable. `ResultError` inherits from `ProcessError`, so the first clause swallows it and the error text in its message is never printed. Move `except ResultError` to the top.

**Subtype check.** Testing for a subtype other than `"success"` hides real failures. When the model refuses, or when the final API request fails, the `ResultError` usually has subtype `"success"`. Test `stop_reason`, then `terminal_reason`.

**Sandbox startup.** Because `"failIfUnavailable": True` is set, a sandbox that fails its startup check causes `query()` to raise `ResultError` rather than continue with unsandboxed commands. The reason is in the exception's `errors` list, which the script never reads.

**Version and coverage.** Catching `ResultError` needs Python Agent SDK 0.2.140 or later. `claude_agent_sdk` also exports `CLINotFoundError` and `CLIJSONDecodeError`, which the same `try` block around the `async for` loop can catch.

The revised handlers, to run inside an `async def` function:

```python
try:
    async for message in query(prompt="Build my project", options=options):
        print(message)
except ResultError as e:
    if e.data.get("stop_reason") == "refusal":
        print(f"Model declined to respond: {e}")
    elif e.terminal_reason == "api_error":
        print(f"API request failed: {e}")
    else:
        print(e.terminal_reason or e.subtype, e.errors)
except ProcessError as e:
    print(f"exit code {e.exit_code}")
```